**Fysigo (Claude marketplace plugin)**

Fysigo is a plugin listed in the Claude marketplace, and it is restricted to users aged 18 and over. It lets a user run a Fysigo coaching practice from Claude, handling work such as training programs, clients and assignments. The plugin does this through the Fysigo MCP connector, the component that links Claude to Fysigo at app.fysigo.com. Its listing opens with the age limit, written as "18+ only."